Tracing a number in a deal review back to where it first appeared is the point of a citation. One connector in the Claude marketplace says in its listing that each figure it reports carries a link, either to a highlighted passage in a document or to the spreadsheet cells that supplied it. This claim belongs to CREparser Deal Review, which reviews commercial real estate deal documents.